**Who decides when a `processing` scan has taken too long?**

*I was waiting for the Claude Plugins API to tell me my plugin version's content scan is overdue. Should I be tracking that myself?*

Yes. The time limit is one you choose, and 15 minutes is an example of such a limit. If the scan is still `processing` when you reach it, check again later and leave the files alone: do not upload the same ones a second time.

Each later read can change the plan. Should it show a different result, such as `errored` or `completed` with `fail`, act on that result instead. Contact support if the scan is still `processing` after you have reached your limit several times.